`transformations` is an optional field on image content blocks (`type: "image"`) in the beta Claude Messages API. It configures the transformations that the server applies to the image before the model observes it. Each key in the object names a condition for which the server transforms images, and the key's value selects the transformation to apply. Keys that are omitted keep their default behavior. Sending an empty object has the same effect as leaving the field out.